Marcus posts a chat notice whenever his release agent pushes code. The notices are unreliable: the branch name is missing, the folder is wrong when the command changes directory first, and pushing three branches does not give him three notices. He has been parsing shell commands to fill the gaps.

The `vcs_state_changed` events of the Claude Agent SDK for TypeScript cover these cases, and they were refined across three versions:

- Version 0.3.232 populated the `branch` field for push operations, taking it from the pushed ref.
- Version 0.3.234 made the events report the directory the shell finished in, so an inner `cd` is reflected.
- Version 0.3.238 changed push events to emit one event per pushed branch.

On 0.3.238 or later, Marcus can send one notice per push event. His handler must expect several events when a single push covers several branches.